**Q: Can Claude run so that data stays in a company's own cloud environment? And does that turn off the monitoring?**

Yes to the first, and not by itself to the second. Claude is offered through AWS Bedrock and Google Cloud Vertex AI as in-tenancy options, meant for organizations whose policy is that data remain within their own cloud environment.

Choosing one of them changes two things: where your data resides and which company you contract with. It does not by itself switch off safety monitoring, the process in which automated systems check for potential harm and only flagged content can reach a human reviewer. Pick Bedrock or Vertex AI for data location and contracting reasons, without assuming that monitoring ends with the move.